Three dated strings have piled up in the notes for a florist's delivery-routing assistant, each gathered at a different time by whoever was connecting Claude to the courier's hosted tool server. A new hire has to sort out which string means what.

All three are beta identifiers for the MCP connector, which lets the Messages API reach remote Model Context Protocol (MCP) servers without a separate client.

- `mcp-client-2025-04-04` is the previous version of the feature and is deprecated.
- `mcp-client-2026-11-21` is the value that the feature's metadata names as its beta header.
- `mcp-client-2025-11-20` is the value that Anthropic's basic Python example sends.

In the Python SDK the value goes in the `betas` argument of `client.beta.messages.create`, which in that example reads:

```python
betas=["mcp-client-2025-11-20"],
```

The new hire marks the April 2025 string as deprecated and keeps it out of new code.